`last_id` is returned at the top level of the response from the Claude API's List Workspace Members endpoint, which is in the beta organization group. The field is a string or null, and it holds the last ID in `data`, the page's array of members. Its use is pagination: passed as the `after_id` query parameter, it brings back the next page.

```
GET /v1/organizations/workspaces/{workspace_id}/members?after_id=<last_id value>
```